Zoom Cobrowse SDK credentials are obtained in three steps, as laid out in the get-started guide of the Zoom plugin for Claude. First, the developer opens the SDK account web portal by going to **Advanced** > **Zoom CPaaS** > **Manage** in the Zoom Workplace account. Second, they click **Build App**. Third, they locate the SDK credentials in the Cobrowse tab.